**Questions from a new Claude Console admin**

A workspace is a section of a Claude Platform organization with its own members, keys, and limits. These answers cover routine administration in the Claude Console.

**Where do I create a workspace?**
Start at `platform.claude.com/settings/workspaces` and click **Create workspace**. On the page that opens, `platform.claude.com/settings/workspaces/new`, enter a name, select an identifying color, and click **Create workspace** once more.

**How does a colleague get access?**
On the Members page (`platform.claude.com/settings/members`), click **Add to workspace**. Pick the workspace, the organization member, and a workspace role, and confirm with **Add to workspace**.

**Which role lets that colleague make API keys?**
Workspace Limited Developer, Workspace Developer, and Workspace Admin all allow personal keys and legacy workspace keys in that workspace. The Claude Code workspace is excepted.

**Do those workspace roles settle every key type?**
No. Service account keys, default workspace keys, and organization-scoped keys turn on the member's organization role.

**How do I take someone out of one workspace only?**
On the Members page, set the **Workspace** dropdown to that workspace, open the **More actions** menu (three dots) on the person's row, select **Remove member**, and click **Remove**. Leaving the dropdown on **All** removes the person from the organization.

**Do these member steps apply on cloud platforms?**
They do not apply on Claude Platform on AWS or Claude Models on Google Cloud (Anthropic managed), where the cloud provider's identity and access management controls who calls the API.